A podcast platform tags long transcripts by topic. The developer picked Claude Fable 5.2 on the belief that only the most expensive model could take in a whole season of episodes at once, and the bill is now higher than planned.

Capacity does not separate these models. Claude Fable 5.2, Claude Opus 5.6, Claude Sonnet 5.6, and Claude Haiku 5.5 all have a 1M-token context window and a 128K max output. Their base prices per million tokens (MTok) differ widely:

| Model | Input | Output |
| :-- | :-- | :-- |
| Claude Fable 5.2 | $8 | $40 |
| Claude Opus 5.6 | $4 | $20 |
| Claude Sonnet 5.6 | $2 | $10 |
| Claude Haiku 5.5 | From $0.10 | From $0.50 |

Claude Fable 5.2 costs twice as much as Claude Opus 5.6 and four times as much as Claude Sonnet 5.6. It is built for demanding reasoning and long-horizon agentic work, so the developer can test whether a cheaper model handles tagging well enough.